Finding the admin profile still active after a privileged login to the Claude API is expected in the `ant` CLI: naming a profile at login activates it. Undoing that takes one command ahead of the login and one after it.

```sh
ant profile list                 # before: note the profile with *
ant profile activate <profile>   # after: restore it
```

When the list showed no `*`, or showed it beside the privileged profile itself, any other listed profile is the one to give to `ant profile activate`.